**Q: To stop breaking preserved thinking I plan to move a file out of `system` and send fewer reminders. Is that as safe as the other fixes?**

Not quite; that one needs an eval. Most fixes for the Claude API's preserved-thinking check preserve behavior, because they change how the history is carried, not what the model is told. Three kinds don't: replacing a compaction scheme, choosing to drop thinking at a boundary, and changing what Claude is told or trusts, which covers both of your changes. Run those against your eval, test suite or outcome checks. A safety fix never waits for the eval, though. If you have no eval, the count of dropped thinking blocks is still a measurement, and any fix that removes an edit to earlier content is safe to propose.